Workflow phases in Claude Managed Agents (beta) currently run one at a time, in the order of the `phases` list, each at most once, and the list holds all of a dynamic workflow run's phases. None of this is promised by the API. A client should match `workflow_run.phase_ended` to its start by `phase_started_id`, not by position, and tell phases apart by `id`, because names aren't guaranteed unique. It should also accept an empty `phases` list, more than one open phase, and a started phase that isn't listed.